**`session.status_idle` while a workflow run is open**

In Claude Managed Agents (beta), `session.status_idle` reports that a session has gone idle, and dynamic workflow runs affect when it appears. A running run holds the session at `running` and suppresses the event, with one exception: an idle with `requires_action`, sent when no thread is working and one is waiting on the client. A paused run has no such hold. An idle break gate, meaning client code that leaves the stream loop on an idle event, can therefore fire while paused runs remain open.